Skill sharing and Share with groups are two controls in the "Policy" tab of Organization settings > Plugins & skills in Claude Enterprise. Under the HIPAA configuration for Claude Code (local mode) and Cowork (local mode), sharing a skill with one member or the whole organization is off until an Owner turns on skill sharing, and sharing with a group is off until an Owner turns on Share with groups. Anthropic's Business Associate Agreement (BAA) covers neither kind of sharing.